**Designing an async custom tool that runs a database migration. What should it do if the same request comes in again?**

Return what already exists. If the migration is still in progress, hand back the job that's running. If it has finished, hand back the stored result. In neither case should the tool start the work a second time. The reason is specific to async tools on the Claude API, where you answer a slow call with `"status": "running"` and send its output later as a late result: in rare cases, Claude calls the same tool again and doesn't use that late result. Make repeat calls safe for any tool whose second run would cost money or change something, as a migration does.